**We're drawing up requirements for an internal analytics assistant, and I'm curious what a big company asked for. What did L'Oréal need from a model?**

L'Oréal's central requirement, as the Claude Platform case study on the company reports it, was sophisticated reasoning for complex analytical and financial tasks. Those tasks involved math, coding and SQL generation. The need was strongest in conversational analytics, where an employee asks a question in natural language and receives an accurate insight in return.

The company also had broader business goals. It wanted to raise productivity by eliminating repetitive tasks so that employees could focus on higher-value work, and it sought to accelerate time-to-market, gain market share and speed formulation research.